Prefill replacement is one item that `/claude-api migrate` covers when it updates a codebase for a newer Claude model. A prefill is assistant-message text that the calling code supplies itself in a Claude API request. The subcommand, provided by the `claude-api` Agent Skill, converts such assistant-message prefill patterns to structured outputs. The conversion is conditional: it is made where structured outputs are applicable.